**After someone approves the browser sign-in for Claude for Government, what does Claude Desktop get, and where is it kept?**

Claude Desktop receives a session. Once the user has signed in through the default browser, matched the pairing code shown there against the one in the app, and approved, Claude for Government issues the app a session belonging to that user. Claude Desktop keeps the session on the device in encrypted form. The session is separate from the bootstrap address in the `bootstrapUrl` setting, which is shared across the agency and contains no credentials or user information.